**At the "apply" stage of an MCP tunnel upgrade, what differs between our Kubernetes cluster and our lone Compose box?**

On Kubernetes, apply the upgrade with the new release's chart version and digest, and record both values. Later changes to that Claude Enterprise MCP tunnel install need them.

On Docker Compose, the choice depends on whether the host must keep serving. A single Compose host that has to keep serving during the upgrade uses the no-gap procedure for applying the change. In all other cases, use the regular procedure.

Treat the cluster and the Compose host as separate installs: each goes through verification and preparation before this stage, and each is followed by a test of the tunnel with a tool call.